**What a finished entry from the finance plugin contains**

Seven columns make up the table in a journal entry from Anthropic's finance plugin: line, account code, account name, debit, credit, department and memo, closed by a total row. Above the table sit the entry type, the period, the preparer and the period end date. Beneath it come the calculation basis and assumptions, a reference to the supporting schedule or documentation, and a yes-or-no reversal line that states the reversal date when the answer is yes. The plugin's `journal-entry` skill prescribes this layout to Claude as its standard format.